At a market research agency, Jonas wants an assistant that can look things up online and run small calculations in code. He asks the platform team where their Terraform data shows whether a model can do either.

They point him to `items.capabilities.server_tools` in the `anthropic_models` data source of the Anthropic Terraform provider. This object covers the web search and code execution server tools, and it holds three read-only attributes:

```text
items.capabilities.server_tools.supported
items.capabilities.server_tools.code_execution
items.capabilities.server_tools.web_search
```

The Boolean `supported` is true when the model supports at least one of the tools. The nested attribute `code_execution` is for the code execution tool, and `web_search` is for the web search tool. Because Jonas needs both, he checks the `supported` value inside each nested attribute. A supported tool can still be rejected for an organization, for example when an admin has turned web search off.